**I assumed the Claude add-in could do anything Excel does. Can I have it run my VBA macro and set up a data table?**

That assumption doesn't hold for these two features. Claude for Excel, the add-in that puts Claude inside Excel, does not support macros and VBA operations, and it does not support data tables. You will need to handle those parts of the workbook without it. Many other native Excel operations are available: Claude can sort, filter, edit pivot tables, apply conditional formatting and create data validation dropdowns when you ask directly. It can also change assumptions while keeping formula relationships intact, with a prompt such as "Flex the growth rate from 5% to 10% and show me the impact on terminal value."